**Claude Max, Microsoft 365 is linked to my work account. How do I swap it for my personal Outlook.com one?**

Disconnect the Microsoft 365 connector and connect it again:

1. Go to your connectors at https://claude.ai/customize/connectors/yours.
2. Select **Microsoft 365**.
3. Select **Disconnect**, which appears on the page or in its three-dot menu.
4. Connect again with the other account.

The same steps work in the opposite direction, from a personal account to a work or school account. Switching is possible on Free, Pro, Max, and Ultra plans, while Team and Enterprise plans support work or school accounts only. Keep in mind that a personal account connects Outlook and OneDrive, and that requests involving SharePoint or Teams need a work or school account.